**Q: We're on a Claude Team plan and moving to Enterprise. I assumed I'd create a fresh Enterprise organization and invite everyone over. Is that the normal route?**

Anthropic recommends the opposite: keep the Team organization you already have and follow the upgrade path to turn it into an Enterprise organization. Upgrading the same organization carries over all of your chat history and conversations, your projects and shared content, and each user's membership and role. Some of your Team plan settings come along too, though not all of them. A brand new Enterprise organization starts empty, so you would be rebuilding the whole setup from scratch.